**Comparing tiers side by side in a Word lesson plan**

To show what each proficiency tier does at each phase of a lesson, the content is gathered into a single grid: tiers run across the columns, phases or features run down the rows, and cells stay within roughly 25 words. That grid is a `table` block in `differentiation.json`. Titles get real heading blocks (`h2`/`h3`) in place of bolded paragraphs, and the brief student-friendly subheading of a scaffold prompt takes a line to itself as an `h3`. Both conventions are Word path rules of the `k12-lesson-differentiation` skill in anthropics/k12-teacher-skills.